Suppose a Claude model arrives on Amazon Bedrock after the release that your self-hosted Claude Managed Agents server runs. Agents on the `bedrock` provider can still use it, because the server reads Amazon Bedrock's lists of Claude models. Reading those lists is on by default. It is controlled by `inference.list_models` (`CMA_INFERENCE__LIST_MODELS`), a `bedrock`-only setting whose default is `true`.